**A running worker that the stats don't count**

At a sensor-calibration company, a hand-built worker polls for jobs without trouble, yet the connection check keeps printing `workers_polling=0`. The team is on Claude Models on Google Cloud (Anthropic managed), where Claude Managed Agents self-hosted sandboxes (beta) require a worker you write yourself.

The likely gap is a header. The `workers_polling` check counts only workers that send `Anthropic-Worker-ID`. Give the worker an ID that no other worker uses, and have it send that same ID in the `Anthropic-Worker-ID` header on every poll for work. Two workers need two different IDs.

After adding the header, rerun the stats call from your own machine, with a Python SDK `client` that uses the platform's credentials, and confirm the value is at least 1:

```python
stats = client.beta.environments.work.stats(environment_id)
print(f"workers_polling={stats.workers_polling}")
```